**Q: Claude for Intune login options?**

Microsoft only. In Claude for Intune, the managed Claude app for iPhone and iPad that Enterprise plan organizations use with Microsoft Intune, employees sign in by choosing "Continue with Microsoft". The app offers no other sign-in method.

That button works only after some preparation by the organization. Anthropic has to enable Microsoft sign-in for your email domains, an admin in your Microsoft Entra tenant has to grant admin consent for the app, and an Intune app-protection policy must apply to the employee, or Claude for Intune signs them out.